Yelena, a data engineer, has heard a coworker praise a way to query chat, email and documents with a single question. She has a terminal open and wants to know exactly what to type to get it.

Anthropic's Enterprise Search plugin installs in two steps. The first command adds the `anthropics/knowledge-work-plugins` marketplace, and the second installs the plugin from it:

```bash
claude plugin marketplace add anthropics/knowledge-work-plugins
claude plugin install enterprise-search@knowledge-work-plugins
```

In the second command, `enterprise-search` is the plugin's name and `knowledge-work-plugins`, after the `@`, is the marketplace added by the first. Once both have run, the README's getting-started steps move on to a first search and a first digest:

```
/enterprise-search:search [your question here]
/enterprise-search:digest --daily
```

How complete Yelena's results are depends on how many sources she connects via MCP.